**Viewing and editing the RBAC group default for Claude Code**

The default for RBAC (role-based access control) groups in Claude Code managed settings has a path of its own, /v1/organizations/claude_code/managed_settings/rbac_group_default, separate from the per-group paths under `rbac_groups`. No group ID is passed when reading it (GET) or changing it (POST), and both requests return `BetaClaudeCodeRBACGroupDefaultManagedSettings`. With the Anthropic TypeScript SDK, the matching beta methods are `retrieve` and `update` on `client.beta.organization.claudeCode.managedSettings.rbacGroupDefault`.

```typescript
const { rbacGroupDefault } = client.beta.organization.claudeCode.managedSettings;

await rbacGroupDefault.retrieve({ ...params }); // GET
await rbacGroupDefault.update({ ...params });   // POST
```